**Hook event support in the Python and TypeScript Agent SDKs**

`PreToolUse`, `PostToolUse`, `UserPromptSubmit`, `Stop`, `SubagentStart`, `SubagentStop` and `PreCompact` are hook events that both Claude Agent SDKs, Python and TypeScript, support. Hooks are callbacks that fire at specific points in the agent loop. The two SDKs are not identical beyond this shared set: the TypeScript SDK includes additional hook events that the Python SDK does not yet support.